**Cutting off a streamed Claude reply at a hard deadline**

A Python program that must stop a streamed Claude API reply at a fixed moment can close the connection from a timer, which ends the loop over events with an error. Two precautions go with it: cancel the timer however the loop exits, and treat any reply finishing at or after the deadline as a `TimeoutError`, because it may be truncated. A completely silent connection can still run past the deadline, ending only once no data has arrived for as long as was left at send time. The Claude Cookbook's latency notebook calls this timer a watchdog, built on `threading.Timer` and `stream.close`.

```python
request["timeout"] = deadline - time.perf_counter()
with client.messages.stream(**request) as stream:
    watchdog = threading.Timer(max(0.0, deadline - time.perf_counter()), stream.close)
    watchdog.start()
    try:
        for event in stream:
            ...
        message = stream.get_final_message()
    finally:
        watchdog.cancel()
    if time.perf_counter() >= deadline:
        raise TimeoutError  # the reply may have been cut short
```